A travel agent bot sleeps every time Claude asks to pause for a slow fare search. Sometimes it sleeps with no search in progress, and sometimes a quick hotel lookup gets stuck behind the sleep.

Async tools on the Claude API, for models that support them, have rules for holding a `wait` call, meaning leaving it unanswered for a while:

* With no call running, don't hold it, because no result can arrive.
* If the response also calls another tool, don't hold it. One message answers every call of a response, so holding delays that tool's first result. This includes a server tool call or an MCP connector call with no result.
* Otherwise, hold it until a running call has a result to send, the user sends a message, or the time limit passes, whichever comes first.

The first two rules fix both of the bot's symptoms.